A product manager at a marketplace company is pitching an assistant for small sellers. Her director asks whether anyone has served merchants at large scale with Anthropic's models on Google's cloud, and what those merchants thought of it.

Anthropic's Claude on Google Cloud page quotes Andrew McNamara, a Director of Applied AI, on this point. He said: "The combination of Claude and Vertex AI helps us empower millions of merchants with our AI-enabled commerce assistant, Sidekick." Vertex AI is the Google Cloud platform on which customers quoted there run Claude. McNamara also reported that a lot of the merchants his company has talked to say that Sidekick "feels like a lifeline for small businesses" and helps them "come out on top." The product manager can cite both the scale and the merchants' reaction, attributing them to McNamara's account of his own company's product.